`{"role": "system", "content": "..."}` appended to `messages[]` is what the Claude API calls a mid-conversation system message. It delivers an instruction from the operator, meaning the application running the conversation, after the exchange has already started. Typical contents are a mode switch, updated context or dynamically injected state. Using it replaces the habit of editing the top-level `system` field when something changes. It works only on models and platforms that support it; no beta header is needed there, and Claude Sonnet 5 is a model that lacks it.